Trained in film school, a young director fills his prompts with camera instructions, and the generated clips come back moving in a stiff, mechanical way. He is using Seedance 2.0 Reference-to-Video (`seedance-2.0-r2v`) through the quickdesign plugin from the anthropics/claude-plugins-community repository, and its QuickDesign skill warns that camera-motion verbs cause defects. The skill names phrases to avoid: "slowly zooms in", "pans across" and "static hold". Its explanation is that Seedance 2.0 R2V produces natural micro-motion on its own, such as breathing, gestures and head turns, and explicit verbs override that with mechanical-feeling motion. The director removes the camera verbs and keeps the prompt to the reference photo label, a brief action and the spoken line, as in the skill's own example:

```
@Image1 in the same setting. Hands at his sides. He says: "..."
No music score. No subtitles or on-screen text.
```